**I saw the term "Agentic SOAR" in connection with Anthropic. What is it, and does the same guide say anything for regulated sectors?**

Agentic SOAR is the name Anthropic's "Zero Trust for AI agents" guide gives to agentic security operations. The guide, published May 27, 2026, explains how to run those operations fast enough to contend with AI-accelerated attackers, in keeping with Anthropic's point that defensive operations must run at the speed of autonomous attackers. On the second question, yes: the guide also covers compliance alignment for regulated industries, including healthcare, finance, and government.